An enum value that arrives from the Claude API with different capitalization than the JSON schema lists is a clue about the model in use. The causes of structured output problems are not identical across model versions, and capitalization differences in enums are one of those that vary. The versions where some causes differ in this way are Claude 5.5 and earlier models.